`--allowedTools`, passed in `claude_args`, sets which tools Claude is allowed in the PR code review example of the Claude Code Base Action README (`anthropics/claude-code-base-action`). The list has six entries. Two are specific git commands run through Bash, `git diff --name-only HEAD~1` and `git diff HEAD~1`. The other four are the file tools `Read`, `Glob`, `Grep` and `Write`.

```yaml
claude_args: '--allowedTools "Bash(git diff --name-only HEAD~1),Bash(git diff HEAD~1),Read,Glob,Grep,Write"'
```